**Q: I'm maintaining a script that pulls our Claude Enterprise token usage, and I've never touched its headers. Where does the API key go, and is a version header mandatory?**

For `GET /v1/organizations/analytics/usage_report` on the Claude API, the key travels as a bearer token in the `Authorization` header. The `anthropic-version` header is optional on this endpoint. A request that sends both looks like this:

```bash
curl -G https://api.anthropic.com/v1/organizations/analytics/usage_report \
    -H 'anthropic-version: 2026-10-21' \
    -H "Authorization: Bearer $ANTHROPIC_API_KEY" \
    -d 'starting_at=2026-09-01T00:00:00Z'
```

The key must have the `read:analytics` scope, and the organization must be on a Claude Enterprise plan. Since this is a legacy report, build anything new on `GET /v1/organizations/analytics/usage`.